The launcher menu is what an M5Stack device shows after being provisioned by the m5-onboard skill from Anthropic's cwc-makers plugin. At power-on a short boot log scrolls past, and the menu then appears automatically. It lists every `.py` file in `/flash/apps/` along with the top-level `/flash/*.py` entries. Arrow keys, or the keyboard's trackpoint-style cursor keys, scroll the list. Enter launches the highlighted app, and ESC returns to the launcher from inside an app.